"The parser must be broken," says a developer at a wind-farm operator. His change viewer shows that someone edited a login Claude uses from Slack, but the columns for hosts, methods and changed fields are all blank. His company uses a customer-managed encryption key.

The parser is fine. Claude Tag credential events and rule events in the Activity Feed leave out the details of a change when the organization uses a customer-managed encryption key, and also when it couldn't be checked for one. Fields such as `updated_fields`, `hosts`, and `methods` arrive empty whatever the change was, so blank values say nothing about the edit.

The events keep their IDs, such as `credential_id` and `rule_id`. The viewer can use them to identify the item, then read the current credential or domain entry with the Claude Tag API (beta, Claude Enterprise organizations only).